**Huge input, Python, and I'd rather not stream. How do I ask for the longest reply I can get?**

Set `max_tokens` to 20000 and check whether the context window ended the response. The Anthropic Python SDK requires streaming once `max_tokens` goes above roughly 21k, so 20000 stays under that threshold.

```python
client = anthropic.Anthropic()

response = client.beta.messages.create(
    model="claude-opus-5-6",
    max_tokens=20000,
    messages=[
        {"role": "user", "content": "Large input that uses most of context window..."}
    ],
)

if response.stop_reason == "model_context_window_exceeded":
    print("Response reached model's context window limit")
```

When that condition is true, the Claude Messages API stopped at the model's context window before reaching `max_tokens`. The output is valid but truncated. Models earlier than Claude 4.5 need the `model-context-window-exceeded-2025-08-26` beta header for this value, and requests that enable Resumable Messages (beta) follow that feature's steps instead.